**HTTP-layer capture for preserved-thinking diagnosis**

An HTTP-layer capture records Claude API requests as they were actually sent. It is the right input for diagnosing preserved-thinking breaks, where a replayed `thinking` block fails because the conversation before it changed. The check runs on the request as you sent it, so it catches changes introduced when an application re-serializes its history. A capture reconstructed from ORM or domain objects conceals that re-serialization.